There are two ways to get a task underway in a Claude Managed Agents (beta) session. The two-step way creates the session, which only registers it, and then sends a user event in a separate request; nothing runs until that event arrives. The one-step way puts the first event directly into the create request. The field that carries it there is `initial_events`, named `initialEvents` in Java and PHP and `InitialEvents` in C# and Go.